**First steps when an agent misbehaves**

*My Claude Managed Agents session finished with a result that makes no sense. Before I rewrite the prompt, where should I look?*

Start with two places. First, check the session's events for `session.error`, which is how a Managed Agents (beta) session reports errors. Second, review the tool results, because a failed tool call often explains unexpected agent behavior.

The Claude Console makes the second check quick. Open the session from `platform.claude.com/sessions` to reach the session viewer, available to Developers and Admins. In the Inspector, the viewer's side panel, the **Tools** tab shows each tool's failures, along with call counts and median duration. Select a tool to see its calls and jump to one in the transcript.